**Exported the spend CSV from claude.ai. Got 40 projects, expected about 90. What's being left out?**

Projects with no spend in the period you chose. The Export CSV on the spend by project or tag page (Organization settings, claude.ai/admin-settings/usage/projects) covers both kinds of project, classic ones and those in the new projects experience, but it lists only projects that had spend in the selected period, and that period goes back 30 days at most. Some projects you expect may also be present under another label: any project that isn't open to your whole organization is named **Private project** in the file. Group by project to get the **Project ID** column for the project tag endpoints (beta, `ce-project-tags-2026-10-09`).